# Reading a competitor's positioning

Positioning analysis looks at a competitor's target customer, category claim, key differentiator and value proposition. The `competitive-brief` skill, part of the product-management plugin in Anthropic's knowledge-work-plugins repository, supplies a list of places to look, a template for summarizing what is found, and a four-level breakdown of how the competitor communicates value.

Five kinds of material serve as evidence of positioning. The homepage headline and subheadline come first on the skill's list, followed by product descriptions on app stores or review sites. Sales pitch decks are a third option, since they are sometimes leaked or shared by prospects. Analyst briefing materials are a fourth, and for public companies the language used on earnings calls is a fifth.

What these materials say is then condensed, for each competitor, into a two-sentence positioning statement:

```
For [target customer] who [need/problem], [Product] is a [category] that [key benefit]. Unlike [competitor/alternative], [Product] [key differentiator].
```

Message architecture analysis asks how each competitor communicates value, and it works through four levels. Level 1 is the category the competitor claims, such as CRM, project management or collaboration platform. Level 2 is the differentiator, meaning what sets the product apart within that category; AI-powered, all-in-one and developer-first are the skill's examples. Level 3 is the value proposition, the outcome being promised, as in closing deals faster, shipping products faster or never missing a deadline. Level 4 covers proof points, the evidence offered, which may be customer logos, metrics, awards or case studies.

Category and differentiator show up in both tools. Proof points have no slot in the positioning statement and are captured only at Level 4 of the message architecture.